A construction company's litigation counsel has an hour before a meeting and finds the bracketed labels beside each legal authority cluttered. He asks Claude to delete them all so the draft reads cleanly while he reviews.

The `/demand-draft` skill in Anthropic's litigation-legal plugin, part of the claude-for-legal GitHub repository, says never to strip or collapse those labels. They are origin tags such as `[Westlaw]` or `[model knowledge — verify]`, and the skill calls them "the signer's fastest signal about which citations to verify before the letter goes out."

The tags also tell him how to order his hour. According to the skill, citations tagged `verify`, meaning `[web search — verify]` and `[model knowledge — verify]`, carry higher fabrication risk than citations retrieved by a research tool and should be checked first. The remaining citations still need a human citator check before sending.